Rafael, a machine learning engineer, uses Claude Code through Google Cloud's Agent Platform. Whenever his Google credentials lapse, he stops work, opens another terminal and reruns the login command. He keeps a sticky note with the command on his monitor.

Claude Code can run that step for him through the setting `gcpAuthRefresh`. It holds a shell command line, as a string, that refreshes Application Default Credentials for a Google Cloud provider. Claude Code runs the command when it finds the credentials have expired or can't be loaded. The key can go in any settings file, so Rafael puts it in `~/.claude/settings.json`:

```json
{
  "gcpAuthRefresh": "gcloud auth application-default login"
}
```

The setting is unset by default, which is why refreshing had been his own job until now.